A data analyst lets Claude Code clean up a folder of export scripts in auto mode, where a classifier checks Claude's tool calls. One call gets blocked. On an older version she used to scroll back through the transcript to work out which command it had been and whether Claude would try again.

Claude Code 2.1.314 (October 30, 2026) improved the messages for calls that auto mode blocks. Each message names the command that was stopped. It also says that Claude may retry and that auto mode checks again when it does, so a retry is not waved through unchecked. Finally, it points to `/permissions` as the place to review the block.

She reads the command name in the message, types `/permissions`, and looks in the tab called Recently blocked. If her messages lack these details, `claude --version` tells her whether she needs to update.